The founder of a small game studio has a meeting with outside counsel tomorrow about a proposed sound designer and does not know what to bring. She is set up as a Non-lawyer and has not yet had an attorney look at the classification. For her, the `worker-classification` skill in the employment-legal plugin of Anthropic's claude-for-legal repository has Claude supply a brief for the attorney with seven items:

- the arrangement as described: work, control, economics, structure
- the jurisdiction and which tests were applied
- test-by-test results with cites and currency
- the gap analysis, which compares the intended structure with what the facts support, marked 🔴 (significant risk), 🟡 (weaker point) or ✅ (no issue), with weak prongs called out
- open questions and what remains unresolved
- what could go wrong
- what to ask the attorney

The brief stands in for a final recommendation until attorney review is confirmed.